`BetaCloudConfigParams` and `BetaLimitedNetworkParams` are request objects for environments in the beta Claude API. The first describes a `cloud` configuration and the second describes its `limited` network policy. In both, fields default to null. They also share a rule for updates: a field that the request omits preserves the value the environment already has. Leaving `networking` or `packages` out of an update therefore keeps the current network policy or package configuration.

```json
"config": {
  "type": "cloud",
  "networking": {"type": "unrestricted"}
}
```

On update, the config above leaves the existing `packages` unchanged.